An architecture firm's internal tool has a "hold on" button that interrupts the Claude Managed Agents (beta) agent comparing material spec sheets. After someone presses it, the tool's loop ends and files the comparison as complete, with most sheets unread.

The agent had started a workflow run, the multi-piece job that dynamic workflows provide, and the interrupt paused it. A paused run is still open, so the work isn't done. It also no longer holds the session in `running`, which lets `session.status_idle` arrive. A loop that breaks on idle without looking at open runs exits too early.

The fix is to keep a set of run IDs, adding at `workflow_run.created` and removing at `workflow_run.status_ended`, and to test it in the Python idle branch:

```python
if not open_runs and event.stop_reason.type == "end_turn":
    break
```

The paused run's ID stays in `open_runs`, so the loop continues.